Activities that record security control attestation changes leave the Compliance API Activity Feed as JSON objects with fields such as `control`, `action`, `status`, `actor` and `created_at`. A team forwarding these Security posture events to its SIEM system may want them expressed in a cybersecurity schema and not only in that native shape. The events can be mapped to one: the Open Cybersecurity Schema Framework (OCSF).